Reviewing last week's activity, Bashir sees that his nonprofit's website name was removed from its Claude organization and then added again right afterward. Nobody remembers deleting anything; a colleague only recalls submitting the name a second time.

The Compliance API explains the pair. In GET `/v1/compliance/activities`, the Claude directory activity `claude_directory_domain_removed` records that an organization removed a domain name it had added, given in `domain` (for example "example.com"). Such names are separate from the organization's email domains. The same activity is also recorded when an organization adds again a domain name that it did not prove in the time allowed. In that case the name is removed and added anew, so a `claude_directory_domain_added` record for the same name is created just after the removal. Bashir can compare `domain` and `created_at` on the two records to recognize this pattern.